`params.json` is the parameter sheet for the trial simulation in the Clinical Trial Forecast skill, part of the anthropics/life-sciences repository. The skill's simulation brief, the prompt given to the agent that builds the simulation, calls this file authoritative and says to implement it literally. When the sheet is ambiguous, the agent is to "choose the simplest faithful interpretation" and write that choice down in two places: the log file `run_log.txt` and the report's "Implementation choices" table.